Olu, a data engineer at a retailer, uses Claude on Google Cloud (Anthropic managed). He wants to know how many tokens a batch of product descriptions takes up, and he has a project name and a workspace ID but no idea which headers should carry them.

Neither goes in a header here. For Claude's beta token-counting endpoint, which counts tokens without creating a Message, both values sit in the URL path on `claude.googleapis.com`:

```bash
curl https://claude.googleapis.com/v1/projects/$ANTHROPIC_GOOGLE_CLOUD_PROJECT/locations/global/workspaces/$ANTHROPIC_GOOGLE_CLOUD_WORKSPACE_ID/invoke/v1/messages/count_tokens \
    -H 'Content-Type: application/json' \
    -H 'anthropic-version: 2026-10-21' \
    -H "Authorization: Bearer $(gcloud auth application-default print-access-token)" \
    -d '{"model": "claude-opus-5-5",
         "messages": [{"role": "user", "content": "Blue ceramic mug, 350 ml"}]}'
```

The project follows `/projects/`, the location is `global`, the workspace follows `/workspaces/`, and `/invoke/` leads into the usual `/v1/messages/count_tokens`.